**Asserting on an MCP server's tools and results**

Confirming that an MCP server exposes the right tools and returns usable results takes a few client calls. `client.listTools()` supplies the tool names for comparison, and `client.callTool({ name, arguments })` runs a tool. A successful call is confirmed by negating the result's `isError`, and its data is read from `structuredContent`.

```typescript
const page = search.structuredContent as { users: { id: string }[]; total: number };
assert.ok(Array.isArray(page.users), "search should return a users array");
```

Here `search` is a `callTool` result, and `assert` is the strict form of `node:assert`. Closing with `client.close()` completes the sequence, which is the example self-check script from the mcp-builder skill's Node/TypeScript SDK v2 guide in anthropics/skills.